Two import lines for the same Go package appear in team chat at a courier company, one with `/v2` and one without. The developer adding Google-billed Claude access to the delivery-note parser has to pick.

The project's existing imports decide. The `googlecloud` package, which provides the beta Go client for Claude Models on Google Cloud (Anthropic managed), exists under both module paths. On the `/v2` path:

```bash
go get github.com/anthropics/anthropic-sdk-go/v2
```

```go
import "github.com/anthropics/anthropic-sdk-go/v2/googlecloud"
```

In a project still on the bare module path, with v1.83.0 or later:

```bash
go get github.com/anthropics/anthropic-sdk-go
```

```go
import "github.com/anthropics/anthropic-sdk-go/googlecloud"
```

Every import of the SDK must use one path, because a mix of the two doesn't compile. If the parser's other files import the bare path, the developer either takes the second form or moves all of them to `/v2` together.